**Q: Our anomaly monitor fired for traffic "below the band" and later marked itself recovered. How far can I trust either message?**

Only partly. The `incident-investigate` checklist in Anthropic's claude-tag-oncall plugin says anomaly monitors have their own failure modes. The band is the range the detector treats as normal, based on its lookback window of recent data. "Below the band" does not mean near zero, so compare the level with the same hour on previous same-weekdays. A burst inside the lookback inflates the band, which makes normal traffic read as low. A long dip does the opposite and drags the band down, so "recovered" may only mean that the detector adapted to the lower level.